**Email to a new operator: the exact values for MCP tunnel release 3.0.0**

Hi Tomás,

You asked what to write down before Thursday's deployment of our Claude Enterprise MCP tunnel. We are using release 3.0.0, which came out on December 15, 2026 and was the first time Helm chart 3 was published. A digest is the `sha256` value that identifies one published artifact, and these were the three for that release:

- Helm chart `tunnel` `3.0.0`: `sha256:0a37c8cdadc366611c92db24d0c13bb616484d036acf7454b1d275fe9d92aa17`
- Proxy image `tunnel-gateway` `v1.0.0`: `sha256:c146ff0fe686494319ef97252d598165e0ae04f75ab0be15b1639bb4db176593`
- Tunnel client image `tunnel-client` `v0.4.9`: `sha256:c2c8d7e0b49f5cd892d76e9912d87a7c543d929425637d7d2fa7a57d1444f94b`

Both image digests start with `sha256:c`, so copy them in full and label each one with its image name.

You also wondered why the list has no image for setup. Release 3.0.0 ran its setup component from the proxy image, so `tunnel-gateway` `v1.0.0` did both jobs. When that setup component created a certificate authority (CA), the CA used ECDSA P-384. Put that in the notes in case someone asks about the key type later.

On the order of work: verifying the release comes before deploying it, so schedule that step first. We have not settled whether this site gets Helm or Docker Compose, but that decision doesn't hold up your preparation, because both methods share one verification step. Read Anthropic's guidance on verifying the release once and it applies to whichever method we pick.

Thanks,
Anneke